**`response.content[0]` is not always the text**

`response.content` in a Claude Messages API response is a list of content blocks, and its first item can be a thinking block rather than the answer. Code that reads `content[0]` may therefore pick up the wrong block. The Claude Cookbook SQL notebook, which calls `claude-opus-5-5` from the Anthropic Python SDK, selects the first block whose `type` is `"text"` and trims surrounding whitespace:

```python
sql = next(block.text for block in response.content if block.type == "text").strip()
```